**When I run an `ant` command with no profile flag, which profile does it use, and how can I check?**

It uses the active profile. A profile is the name under which Anthropic's `ant` CLI stores a sign-in, and the active one is `default` until you make another profile active. The rule covers every command that doesn't name a profile, including a plain `ant auth login`.

To check, list your profiles and look for the asterisk:

```bash
ant profile list
```

A sign-in can move that asterisk. If the sign-in names a profile, either with `--profile` or through the `ANTHROPIC_PROFILE` environment variable, the named profile becomes the active one. After `ant auth login --profile work`, for example, commands that name no profile run under `work`.